Weeks after setup, a legal operations manager named Tom wants to check which age limits he chose for reference material, and he needs to know where to look. The Legal Builder Hub plugin keeps his practice profile at `~/.claude/plugins/config/claude-for-legal/legal-builder-hub/CLAUDE.md`. Its cold-start-interview skill tells Claude to write the thresholds to a `## Freshness reminders` section of that profile, placed after `## Sources I trust` and before `## Installed starter pack`. The section holds a table with the columns Content category, Max age before reminder and Rationale.

What appears in the table depends on his answer during the interview. Tighter numbers from the user are written in place of the defaults. If Tom said "use defaults," the default table is written as is: regulatory 6 months, procedural 12 months, stylistic 24 months and unknown 3 months.